Customer payments that were received but have not yet been deposited count as an open item in a month-end close rather than as cash on hand. That is the rule the month-end-prep skill of Anthropic's Small Business plugin gives Claude for Zoho Books ledgers. Such payments appear as a large month-end balance on one entry in the `list_bank_accounts` output, an entry that is a cash account even though it is listed among the banks. Its name is `Undeposited Funds`.